Dana, a loan officer at a lender that keeps its home loans in nCino Mortgage, already has Claude open for much of her day and wonders whether she could work her loan pipeline from the same window. The plugin for this is nCino Mortgage LO MCP, listed in the Claude marketplace on claude.com with the tagline "Manage nCino Mortgage pipeline with Claude." It lets loan officers manage their nCino mortgage pipeline directly from Claude, by conversation. The MCP in the name refers to the Model Context Protocol, the open protocol that the plugin is built on. To start, Dana opens the listing at claude.com/marketplace/plugins/ncino-mortgage-lo-mcp and uses its "Add to Claude" link, which opens in a new tab.